An IT helpdesk bot used to declare its ticketing server at the start of every conversation, with settings already worked out. The team now wants to attach that server only when a chat turns into a ticket, and they expect to rewrite those settings in some new format.

No rewrite is needed on the Claude Messages API. An `mcp_toolset` is the object that offers an MCP server's tools to Claude. When it is added mid-conversation as the `definition` of a `tool_definition` inside a `tool_addition` block, in a `role: "system"` message, it is the very object that would otherwise sit in `tools`. Its `default_config` and `configs` fields come along unchanged, so the team can move their existing entry as is.

This is a beta. Requests send `inline-tools-2026-09-15` together with one of `mcp-client-2026-09-15` or `mcp-client-2026-11-21`, after checking that the platform accepts that header.